**Could someone paste a complete curl command for pulling up a Managed Agents memory store on Amazon Bedrock? I keep finding only fragments.**

Here is the whole command for the beta Retrieve a Memory Store endpoint:

```bash
curl https://bedrock.$AWS_REGION.amazonaws.com/anthropic/v1/memory_stores/$MEMORY_STORE_ID \
    -H 'anthropic-version: 2026-10-21' \
    -H 'anthropic-beta: managed-agents-2026-04-01' \
    --aws-sigv4 "aws:amz:$AWS_REGION:bedrock" \
    --user "$AWS_ACCESS_KEY_ID:$AWS_SECRET_ACCESS_KEY" \
    -H "x-amz-security-token: $AWS_SESSION_TOKEN"
```

Set five environment variables first: `AWS_REGION`, `MEMORY_STORE_ID` (the store's ID, which starts with `memstore_`), `AWS_ACCESS_KEY_ID`, `AWS_SECRET_ACCESS_KEY` and `AWS_SESSION_TOKEN`. The first two headers give the API version and the Managed Agents beta, and the last three lines handle AWS SigV4 authentication. A 200 response holds the store as a `BetaManagedAgentsBedrockMemoryStore` object.